The testing requirements in the sample REST API prompt of Anthropic's guide "Scaling agentic coding across your organization" ask Claude Code for unit tests for all service functions and integration tests for all API endpoints. They also call for test data factories for consistent test setup, both positive and negative test cases, and authentication and authorization test scenarios. Code coverage must reach a minimum of 90%.